Writing a fetch client for Canopy's tickets, Dmitri is unsure whether the project id belongs in the URL when he edits a single ticket.

It does not. The Canopy build plan (`prompts/canopy/BUILD_PLAN.md` in the archived repository anthropics/riv2025-long-horizon-coding-agent-demo) specifies a JIRA-like app, and its route map in `shared/src/endpoints.ts` splits issue routes in two. Creating and listing happen under the project; reading, updating and deleting use the issue's own id:

```typescript
createIssue: { method: 'POST', path: '/projects/:id/issues', body: CreateIssueSchema, response: IssueSchema },
listIssues: { method: 'GET', path: '/projects/:id/issues', query: PaginationSchema, response: z.array(IssueSchema) },
getIssue: { method: 'GET', path: '/issues/:id', response: IssueSchema },
updateIssue: { method: 'PUT', path: '/issues/:id', body: UpdateIssueSchema, response: IssueSchema },
deleteIssue: { method: 'DELETE', path: '/issues/:id', response: z.object({ success: z.boolean() }) },
```

Dmitri's edit is therefore a PUT to `/issues/:id`. The list takes `PaginationSchema`, the shared Zod schema for paging, as its query.